**Should each round get its own dashboard file?**

Names like `dashboard-round1.html` and `dashboard-round2.html` are the pattern to avoid when hand-writing a page for a `claude-api` skill eval or hillclimb. Whenever a step or round completes, the existing file is rebuilt in place under its original name. The page can therefore include a round that hasn't finished, and readers need to be able to tell. Such a round carries the label `N/M cases`.